An allow-all server is the smallest Inference hooks integration that works. Inference hooks, a Claude Enterprise-only feature, have Anthropic `POST` conversation transcripts to your AI security server for a verdict. The allow-all version drains each body, which can run to megabytes, and replies with HTTP 200, the header `Content-Type: application/json`, and this body:

```json
{"action": "allow"}
```

Because it checks nothing, it also accepts requests that carry no signature. Add signature verification before you enforce.